Agents in a Claude plugin are specialists that Claude can delegate part of a task to. They work in Cowork and Claude Code. Chat skips a plugin's agents, with one exception: a conversation with the unified Claude experience, which combines chat and Cowork. The plugin's page, opened from claude.ai/customize/plugins/yours, lists the agents it contains.